An IT specialist at a parks department wants Claude to reach the department's maintenance records system. Field coordinators use Claude Desktop and two engineers use Claude Code, and she is bracing herself to set up the same link separately for each product.

Claude for Government spares her the duplicate work through the **Connectors** setting. A connector lets Claude reach one of the agency's systems. Each one is defined once and then applied to the products the administrator chooses, and the setting applies to all products. As a tenant administrator or organization owner, she opens the admin portal's **Config** page, goes to **Integrations**, defines the connector on the **Connectors** card, and chooses Claude Desktop and Claude Code for it. The default is none, so an agency has no connectors from this setting until an administrator adds them.